An operations analyst at a media agency is compiling an inventory of the links between Anthropic and the agency's private network. For each one she needs a readable label, the time it was set up, and whether it has been retired.

Each link is an MCP tunnel, which lets Anthropic reach MCP servers inside a private network. The `anthropic_beta_tunnel` data source of the Anthropic Terraform provider gives her three read-only String attributes for the job. `created_at` is an RFC 3339 datetime string for when the tunnel was created. `archived_at` uses the same format for when it was archived, and it is null if the tunnel is not archived, which answers her retirement question. `display_name` is a human-readable name of 1-255 characters and is null if unset, so her inventory has to allow for tunnels without a label.